Claude's code execution tool runs Python and Bash code inside a secure, sandboxed container during a Claude API conversation. With it, Claude can analyze data, perform complex calculations, build visualizations, create and edit files, process uploaded files and iterate on a solution. A request made with the Python SDK enables it through the tool list:

```python
tools=[{"type": "code_execution_20250825", "name": "code_execution"}]
```

Container data is retained for up to 30 days, which makes the tool ineligible for zero data retention (ZDR).